The Platform Zero Data Retention terms need a preliminary step for companies serving Claude through any cloud platform: contact the Anthropic account team before accepting, because the team might have to set up access first. Until the team confirms that zero data retention (ZDR) is on for that platform, don't rely on it, and don't move eligible customers' traffic there. On Amazon Bedrock, you might also have to opt in at AWS after accepting the terms.